**Hiding a tool's result from Claude with a Claude Code mod**

A mod can let a tool call travel through the chain and still keep Claude from reading what came back. On the `tool.call` event in Claude Code, the hook first waits for `next`, the function that hands the event to the next handler, and only afterward returns a `deny`. That late refusal withholds the result. To prevent the command from running in the first place, the hook has to return its `deny` without calling `next`.